**Q: I assume the sample CMakeLists.txt for the Zoom Meeting SDK on Linux gives me an optimized release build out of the box?**

It doesn't. The CMakeLists.txt template in the Meeting SDK Linux reference of the partner-built Zoom plugin for Claude (anthropics/knowledge-work-plugins) is a Debug build compiled with `-std=c++11 -g -O0`. It asks for CMake 3.16 at minimum and requires the PkgConfig and ZLIB packages. GLib, which the template notes is required for the main loop, is located through `pkg_check_modules`, along with GIO:

```cmake
cmake_minimum_required(VERSION 3.16)

project(meetingSDKDemo CXX)
set(CMAKE_CXX_FLAGS "${CMAKE_CXX_FLAGS} -std=c++11 -g -O0")
set(CMAKE_BUILD_TYPE Debug)

find_package(PkgConfig REQUIRED)
find_package(ZLIB REQUIRED)

# GLib (required for main loop)
pkg_check_modules(GLIB REQUIRED glib-2.0)
pkg_check_modules(GIO REQUIRED gio-2.0)
```